An `APIConnectionError` from a generated test under `test/anthropic/resources/**` in the `anthropic` Ruby gem's repository signals that the mock server is not running. Those tests, the `ResourceTest` suites, expect it on port 4010 or at the address in `TEST_API_BASE_URL`. Location alone does not decide the need: `resources/messages/streaming_test.rb` and `resources/beta/messages/streaming_test.rb` live in that directory but are hand-written and use WebMock offline, as do the client, middleware, credentials and helper tests of anthropic-sdk-ruby.